**Deciding what to do with each tool call**

*Given a tool-use event in Claude Managed Agents, how should my Python client choose between prompting, running and ignoring it?*

Anthropic's reference loop (beta sessions API, Python 3.11+, `anthropic` 2.19.0+) looks up the state it tracked from confirmation and result events, and otherwise uses `call.evaluated_permission`. With `ask`, it prompts for confirmation, whatever the tool type. With `allow`, it runs the tool only for an `agent.custom_tool_use` call. Denied or closed calls get no action. A custom tool call with any other permission value raises an error and isn't executed.

```python
def next_step(call):
    state = states.get(call.id, call.evaluated_permission)
    if state == "ask":
        return confirm
    if call.type != "agent.custom_tool_use" or state in ("deny", "closed"):
        return None
    if state == "allow":
        return run
    raise RuntimeError(f"Not running {call.id}: its permission is {state}")
```

`confirm` asks the user and sends the answer; `run` executes the tool and sends its result.